Before recommending an AI integration to her department, a systems analyst wants to know whether it can actually create things in the team's workspace or only read from it. She looks for the names of the actions it exposes.

The Fibery plugin for Claude, which connects Claude to a workspace on the Fibery work platform, shows its tools in its Claude marketplace listing. Several are for building content and structure:

```
create_databases
create_entities
create_automation
create_custom_app
create_custom_app_dev_token
create_report
```

These names line up with what the listing says Claude does in Fibery: it sets up databases and automations from a described process, builds custom apps on Fibery data, and turns answers worth keeping into live reports. For the analyst, the tool names confirm that the plugin includes creation tools.